To keep an antique auction watcher from refreshing listings too often, its developer puts a counter inside the function that approves addresses. The counter never moves when Claude refreshes a page.

That function is the URL policy of the browser toolset, which is in beta in Anthropic's Python SDK (`url_policy`) and TypeScript SDK (`urlPolicy`). The SDK calls it only for `navigate`, and skips it when the value is `"back"`, `"forward"`, or `"reload"`. Those three values do arrive in the driver's own `navigate` method as `input.url`, so the counter belongs in the driver, the class that operates the browser.

The policy isn't a network control either. It sees the URL in each `navigate` call and nothing more. Clicked links, submitted forms, redirects, and a page's own requests need request interception in the driver and egress rules on the container.